**What does the Candid connector actually add to Claude?**

*I saw "Candid" in the connector list on Claude.ai. I work at a small charity. Is it useful to me, and is it a finished product?*

It likely fits your work. The Candid connector links Claude to Candid's nonprofit and philanthropic data, which covers 1.9M+ nonprofits and foundations, expert knowledge resources, and a taxonomy called the Philanthropy Classification System. People use it for organizational research, grant discovery, and sector analysis, so a charity looking for funders is a typical user.

On maturity: the connector is in beta, with core functionality available. It depends on Claude's ability to use remote connectors, and it is offered to users on paid Claude plans.